Sometimes a rule should fire only when several checks hold together, for instance when a file's path looks sensitive and the text being added also contains KEY. Each check is written as an entry with `field`, `operator` and `pattern`:

```markdown
conditions:
  - field: file_path
    operator: regex_match
    pattern: \.env$|credentials|secrets
  - field: new_text
    operator: contains
    pattern: KEY
```

If any single entry fails to match, the rule does not trigger. Anthropic's hookify plugin calls a rule built on such a `conditions` list an advanced rule.